Where do an agent's tools run? For Claude Managed Agents, one answer is Anthropic's infrastructure. A second answer was added on May 19, 2026, giving developers an alternative to having tool execution take place on Anthropic's side. The feature that provided this choice is called self-hosted sandboxes, and it is part of Claude Managed Agents.